Suppose a response from Claude calls both `run_tests` and the wait tool in an async tools loop on the Claude Messages API. The application doesn't pause: with a limit of 0 seconds, it only picks up background calls that are already done. Pausing is for responses in which every call is `wait`. There the limit is the smallest of your maximum wait, such as 600 seconds, and each integer that the wait calls give as `timeout_seconds`.

```python
# Python; calls holds the response's tool_use blocks
limit = 0
if all(call.name == "wait" for call in calls):
    timeouts = [call.input.get("timeout_seconds") for call in calls]
    limit = min([600, *(t for t in timeouts if isinstance(t, int))])
```